Lucía maintains a Python MCP server for a small library. Her tool that reindexes the catalogue shelf by shelf keeps getting cut off in Claude Code, and she wants the shortest list of edits that will stop it.

The tool needs progress updates, short messages on how far along it is, which reset Claude Code's idle timer. With the MCP Python SDK they take three changes:

1. Write `async def` in place of `def`.
2. Import `Context` and add the parameter `ctx: Context`.
3. Call `await ctx.report_progress(...)` each time part of the work finishes, with a number that rises on every call.

```python
from mcp.server.mcpserver import Context

@mcp.tool()
async def reindex_catalogue(shelves: int, ctx: Context) -> str:
    """Reindex the catalogue, one shelf at a time."""
    for shelf in range(1, shelves + 1):
        await reindex(shelf)  # Lucía's own function
        await ctx.report_progress(shelf)
    return "The catalogue is reindexed."
```